When building a worker for a `self_hosted` environment in Claude Managed Agents, a developer has to supply and run the file and bash tools, but nothing for searching the web or retrieving a URL. Anthropic's servers perform those two operations regardless of environment type, exactly as they do for `cloud` environments. The tools in question are `web_search` and `web_fetch`, the web tools of the prebuilt `agent_toolset_20260401` toolset.